A craft brewery is about to let its tasting-notes generator call the Claude API from a self-managed Kubernetes cluster, and the team lead wants a short checklist for deciding which pods get through.

The control is the `match` block of a Workload Identity Federation (WIF) federation rule, which states what a pod's service account token must contain before Anthropic exchanges it. Keep that block as tight as the use case permits. Four practices cover it:

1. Write the full `system:serviceaccount:<namespace>:<name>` subject, with no trailing `*`.
2. Require an `audience` on the rule and give the pod's `serviceAccountToken` projection the same value, so default-audience tokens are rejected.
3. Create a distinct rule and Anthropic service account per namespace instead of stretching one rule.
4. Where clusters share an issuer URL and use `inline` JWKS keys (the cluster's pasted signing-verification keys), register each cluster as its own federation issuer and bind rules to that issuer only.